A permissions gap on the host can keep memory stores from mounting in a self-hosted Claude Managed Agents environment: the account that runs the worker has no right to make new directories beneath `/mnt/memory`. One command closes the gap, with `<worker-user>` replaced by that account's name:

```bash
mkdir -p /mnt/memory && chown <worker-user> /mnt/memory
```

You can recognize this case by a pair of messages in the worker log, `cannot create the memory store's folder` and `the worker host must make this mount path writable`.